A portfolio analyst wants to see how a suggested mix of funds stacks up against what a household owns today. One of the suggested funds is a new addition, and she wonders whether that affects the result.

The drift-analysis template of the portfolio-rebalance-review skill, part of Anthropic's Claude for Financial Advisors plugin, has a "Performance comparison" line under its Before / After table. It appears only when two conditions hold: the advisor asked for the current-against-proposed comparison, and the proposed book (the proposed portfolio) was saved.

When included, it reports the periods for which both the current and the proposed books have history, and the difference between them. Where a recently added holding narrowed that shared window, the line must say how short the window is. It describes past periods only and makes no claim about future behavior.